# Code review: summarizing environment configs from the Compliance API

The Python function under review summarizes the `config` object on environment activities returned by `GET /v1/compliance/activities`.

```python
def summarize(config):
    return {
        "hosted": config["type"] == "cloud",
        "limited": config["networking_type"] == "limited",
        "hosts": config.get("num_allowed_hosts") or 0,
        "has_script": config.get("init_script_sha256") is not None,
    }
```

**Wrong type name.** `cloud` is the Claude API's name for an environment hosted by Anthropic. The activity feed calls it `anthropic_cloud`. The other two types are `byoc`, a self-hosted environment on the customer's infrastructure (`self_hosted` in the Claude API), and `bridge`, which represents a machine the customer runs, such as a laptop.

**Older networking values are missed.** Besides `"limited"`, `"unrestricted"` and `"unspecified"`, older records may say `"custom_only"` or `"package_managers_and_custom"`. Both are earlier forms of `limited`.

**Unset is turned into zero.** `num_allowed_hosts` is the number of allowlisted hosts, and it is unset when the networking mode has no allowlist. That state differs from a count of 0.

**The script test fails.** An environment with no init script (the setup script in Claude Code) still gets a digest, namely the SHA-256 of the empty string. `init_script_size_bytes` is 0 in that case. The script itself is never recorded.

**Counts are worth adding.** `num_environment_variables` and `num_packages` (distinct package specs across every package manager) are counts only. Variable names, values and package specs never appear.

```python
LIMITED = {"limited", "custom_only", "package_managers_and_custom"}

def summarize(config):
    if config.get("type") != "anthropic_cloud":
        return {"type": config.get("type")}
    size = config.get("init_script_size_bytes")
    return {
        "type": "anthropic_cloud",
        "limited": config["networking_type"] in LIMITED,
        "hosts": config.get("num_allowed_hosts"),
        "has_script": None if size is None else size > 0,
        "variables": config.get("num_environment_variables"),
        "packages": config.get("num_packages"),
    }
```